**Q: I'd like daily Claude activity for just two of our teams instead of the whole company. How do I narrow the summaries down?**

Use the `filter[]` query parameter on the Claude API's `GET /v1/organizations/analytics/summaries` endpoint. Filters take the form `dimension:value`, and the only supported dimension is `rbac_group_id`, the id of an RBAC (role-based access control) group. If each team is an RBAC group, repeat the parameter once per group:

```
filter[]=rbac_group_id:{id}&filter[]=rbac_group_id:{id}
```

Repeated filters are combined with OR, so the series covers members of either group. You can send at most 100 entries. On filtered rows, the org-wide seat and invite fields and the adoption rates derived from them are null. The endpoint requires a Claude Enterprise plan and a `read:analytics` API key.